# Worked example: extending a checkpoint from size 1180 to 1207

An operator holds a checkpoint, the signed commitment to a log's contents, from the Access Transparency transparency log. This Compliance API feature is in beta for eligible customers. The held checkpoint has tree size 1180, and the operator wants evidence that the current log still extends it.

The consistency endpoint takes that earlier size as its required integer `from`. The optional string `organization_id` is left out here.

```bash
curl --fail-with-body -sS -G \
  "https://api.anthropic.com/v1/compliance/transparency_log/consistency" \
  --data-urlencode "from=1180" \
  -H "x-api-key: $ANTHROPIC_COMPLIANCE_ACCESS_KEY" \
  -H "anthropic-version: 2026-10-21"
```

The reply, abbreviated:

```json
{
  "type": "transparency_log_consistency_proof",
  "hashes": [
    "dGw0aPzu2N0pdc4C5ZAvNIbkXF7J6F9ZQLkPpV6v8Vg=",
    "9PSWm1T9RUmhjF6z6YQzB9CW6E2m2n3mK0aVgqf5Qm0=",
    "..."
  ],
  "checkpoint": "axt.anthropic.com/25f6429a-3293-49bf-afed-cb312911554b\n1207\nC6C4HzGRqDNlbu54LWCvpDX0NcB5DRTmLcjM4u5vWUI=\n\n— axt.anthropic.com/25f6429a-3293-49bf-afed-cb312911554b q83vATBFAiEAvL8m…(base64)…\n"
}
```

The `type` value is the same on every consistency response. The `hashes` array lists base64 proof hashes in RFC 9162 order. The `checkpoint` string is the latest signed checkpoint, the one the proof reaches, and its tree size here is 1207.

While 1207 remains the latest size, other values of `from` behave as follows:

- `from=1` through `from=1207` are within the accepted range.
- `from=1207` matches the latest size and returns the empty proof.
- `from=0` and `from=1208` fall outside the range and return `400`.

Suppose the log could no longer prove that it extends the size-1180 checkpoint it had signed. The operator would record that outcome as a verification failure and would not treat it as a usage error.